# How Claude Desktop detects a replaced policy on a device

An organization can configure a policy in Claude Desktop, and Claude Desktop sends values from it to Claude Code as managed policy. A device can also have Claude Code managed settings of its own, and those settings can replace the values that Claude Desktop sent. Claude Desktop 5.1231.0 or later checks for this case.

The check runs each time Claude Desktop starts Claude Code on the device for a session in the Claude tab or the Code tab. Claude Desktop asks Claude Code whether it applies the managed policy values that were sent, and the answer leads to one of three outcomes.

1. **Claude Code applies the values.** The check passes. Applying at least one of the sent values is enough to pass, so a pass does not prove that all of them are in effect. Claude Code can leave out part of the policy while no message and no event appear.
2. **Claude Code doesn't apply them, but nothing is lost.** Claude Desktop compares the organization's policy with the managed settings that Claude Code applies instead. When those settings hold every limit from the policy, there is no message, warning, or event.
3. **Claude Code doesn't apply them, and a limit is missing.** The session is not blocked and continues. Claude Desktop reports the problem in a Code session, on the device, and on the organization's collector. The collector is included only if `otlpEndpoint` is set and `otlpDesktopLogLevel` isn't `off`.

Two kinds of session fall outside this on-device check. A session over SSH has its own check of policy status on the remote host, and a Code session in WSL has its own check of policy status in WSL.